An e-book publisher opens a separate Claude workspace for each imprint. Its build pipeline already authenticates in the fiction workspace, poetry is launching next, and a discontinued imprint should lose access. The developer was about to duplicate the configuration once per imprint.

One Workload Identity Federation (WIF) federation rule, the record binding an issuer to a service account, can mint tokens in several workspaces. The Claude Admin API manages that set through a subresource:

```text
GET    /v1/organizations/federation_rules/{rule_id}/workspaces
POST   /v1/organizations/federation_rules/{rule_id}/workspaces
DELETE /v1/organizations/federation_rules/{rule_id}/workspaces/{workspace_id}
```

The developer adds poetry with `POST`, removes the old imprint with `DELETE`, and confirms with `GET`. This list returns the full set without pagination, so no cursor loop is required. Requests use an `org:admin` OAuth token. The service account must also be a member of a workspace before federated tokens can act in it.